`client.leaveMeeting()` and `client.endMeeting()` are the meeting control methods of the Zoom Meeting SDK Web Component View, called on the client from `ZoomMtgEmbedded.createClient()`. `leaveMeeting()` leaves the meeting. `endMeeting()` ends the meeting and is host only. The partner-built Zoom plugin in anthropics/knowledge-work-plugins shows both calls with no arguments.

```javascript
// Leave meeting
client.leaveMeeting();

// End meeting (host only)
client.endMeeting();
```